**Practice problems: what survives a broken Claude stream?**

Each problem involves a streaming Messages API request to `claude-opus-5-6`, a Claude 4.6 and later model, cut off by a network error.

**Problem 1.** The response so far is three paragraphs of plain text, and the request uses neither structured outputs nor strict tools.
*Answer:* Capture and resume. Save what was received, send a continuation request whose user message contains that text and asks the model to continue, then stream the rest from the point of interruption.

**Problem 2.** A `text` block finished, and the cut came while `input_json_delta` events were filling a `tool_use` block for a non-strict tool.
*Answer:* The incomplete tool use block cannot be partially recovered. Resume from the text block, since it is the most recent one.

**Problem 3.** The cut came in the middle of a `thinking` block. Which events were carrying it, and can the fragment be kept as a resume point?
*Answer:* Thinking output streams through `thinking_delta` and `signature_delta` events. The fragment is not a resume point, because thinking blocks share the limitation of tool use blocks.

**Problem 4.** The request uses structured outputs, and most of the output has arrived.
*Answer:* Discard all of it and send the request again. Structured outputs and strict tools are the exception to capture-and-resume.

**Problem 5.** Apart from failures, the team wants tool arguments to arrive sooner. Which feature fits?
*Answer:* Fine-grained tool streaming, which sends tool input JSON with no server-side buffering and so lowers latency.